**Troubleshooting: an MCP tunnel is missing or unreachable in a Claude Managed Agents session**

These checks cover MCP tunnels on Claude Platform (research preview), which carry traffic to MCP servers in your private network, when you attach one through the **Create session** dialog box in the Claude Console.

**You cannot add an MCP server to the agent you picked.** The dialog box adds MCP servers only to a new agent. Open the **Agent** dropdown, choose **Create new agent**, and fill in **Name**.

**The tunnel is absent from Select a server.** Tunnels sit at the top of that dropdown, but only those that meet two conditions: they belong to the workspace selected in the sidebar, and they have an active CA certificate. Check the workspace picker first. Then open the tunnel's detail page and look at **Certificates**. Anthropic uses the registered CA certificates to verify inner TLS to your proxy, so a tunnel without an active one accepts no connections and stays out of the picker. Rows with a **Revoked** badge remain listed, so read the badges rather than counting rows. Up to two certificates can be active at once.

**No traffic reaches the server.** Creating a tunnel establishes no connectivity. Confirm that the tunnel stack is running in your network, on a single host through Docker Compose or on Kubernetes through Helm, and that it has dialed in with the tunnel token.

**A warning says the environment blocks MCP servers.** Click **Edit environment**, and under **Networking** add the host shown on the server card's **Resolves to** line, for example `wiki.abcd1234.tunnel.anthropic.com`, to **Allowed hosts**. Leave **Allow MCP servers** unchecked, as recommended, and click **Save**.